**Q: DoD tenant. Same Graph hostname as GCC High for the Claude Desktop Microsoft 365 connector?**

No. The two clouds share a sign-in host but use different Microsoft Graph hosts. The Microsoft 365 connector for Claude Desktop (Claude for Government) calls Microsoft from each member's device, so devices need outbound HTTPS access to the pair that matches the tenant's Azure cloud:

| Azure cloud | Sign-in host | Microsoft Graph host |
| - | - | - |
| Commercial and GCC | `login.microsoftonline.com` | `graph.microsoft.com` |
| US Government GCC-High | `login.microsoftonline.us` | `graph.microsoft.us` |
| US Government DoD | `login.microsoftonline.us` | `dod-graph.microsoft.us` |

A DoD tenant therefore allows `login.microsoftonline.us` and `dod-graph.microsoft.us`. Standard GCC uses the same `.com` hosts as Commercial tenants.